A computer science student building a capstone project has a Windows app that joins Zoom meetings. All she holds so far is a pointer to the meeting service, and she can't see how to get from there to the AI features.

The route takes two steps in the Zoom Meeting SDK for Windows. It starts at `IMeetingService`, where `GetMeetingAICompanionController()` returns the `IMeetingAICompanionController`. The helper she wants then comes from its own getter on that controller. The Zoom plugin in Anthropic's knowledge-work-plugins repository shows the path with a null check after each step, returning early if either pointer is null:

```cpp
IMeetingAICompanionController* aiCtrl = meetingService->GetMeetingAICompanionController();
if (!aiCtrl) return;

IMeetingAICompanionSmartSummaryHelper* summaryHelper = 
    aiCtrl->GetMeetingAICompanionSmartSummaryHelper();
if (!summaryHelper) return;
```

This code reaches the Smart Summary helper. The AI Query helper follows the same pattern, with `GetMeetingAICompanionQueryHelper()` as the second call.